**Instrumentation guide: recording how Claude Messages API calls end (Python SDK)**

A useful log separates requests that failed from responses that succeeded and stopped for a stated reason. Failures arrive as HTTP 4xx or 5xx errors. Successful responses carry `stop_reason` in the body, which explains why Claude stopped generating. The two need separate code paths.

**Non-streaming, long-output calls.** Record the outcome along with `response.usage.output_tokens`, the number of tokens generated.

```python
try:
    response = client.beta.messages.create(
        model="claude-opus-5-6",
        messages=[{"role": "user", "content": prompt}],
        max_tokens=20000,
    )
    match response.stop_reason:
        case "model_context_window_exceeded":
            print("context limit", response.usage.output_tokens)
        case "max_tokens":
            print("requested count reached", response.usage.output_tokens)
        case "refusal":
            print("refused")
        case _:
            print("natural completion", response.usage.output_tokens)
except anthropic.APIStatusError as e:
    print("HTTP error", e.status_code)
```

Three of these labels describe length. `model_context_window_exceeded` marks a response that filled the context window, `max_tokens` marks one that produced exactly the requested token count, and the default case covers natural completion.

The `refusal` label deserves its own counter, because it calls for a different follow-up. Claude declined to respond, and the request can be retried on a fallback model. Teams can choose a server-side retry or implement it in their client.

**Streaming calls.** Capture the reason while looping over the stream's events. Filter on the event type, then guard the value before logging it.

```python
with client.messages.stream(
    model="claude-opus-5-6",
    max_tokens=1024,
    messages=[{"role": "user", "content": prompt}],
) as stream:
    for event in stream:
        if event.type == "message_delta":
            stop_reason = event.delta.stop_reason
            if stop_reason:
                print("stream ended:", stop_reason)
```

These snippets only record outcomes. If a request enables Resumable Messages (beta), use that feature's steps to act on `max_tokens`, `refusal` or `model_context_window_exceeded`.